An evaluation script for a furniture delivery assistant will run the same question and lookup function against many Claude models, and its author needs to know which IDs belong in the test matrix. The pattern under test is the Messages API tool loop with thinking, where Claude thinks, calls a tool, and answers once the result arrives in a second request. These models are listed as supporting it:

- **Haiku:** `claude-haiku-5-5`, `claude-haiku-4-5-20251001`
- **Sonnet:** `claude-sonnet-5-6`, `claude-sonnet-5-5`, `claude-sonnet-5`, `claude-sonnet-4-6`
- **Opus:** `claude-opus-5-6`, `claude-opus-5-5`, `claude-opus-5`, `claude-opus-4-8`, `claude-opus-4-7`, `claude-opus-4-6`, `claude-opus-4-5-20251101`
- **Mythos:** `claude-mythos-5-2`, `claude-mythos-5-1`, `claude-mythos-5`, `claude-mythos-preview`
- **Fable:** `claude-fable-5-2`, `claude-fable-5-1`, `claude-fable-5`

That makes twenty IDs across five families. The chosen ID goes in the request's `model` field, and the follow-up request repeats the same value. Two entries, Haiku 4.5 and Opus 4.5, include a date suffix that is part of the listed ID.